**`allowed_domains` is the allowlist, `blocked_domains` the denylist**

`allowed_domains` confines a web tool in Claude Managed Agents (beta header `managed-agents-2026-04-01`) to the hosts it lists. `blocked_domains` does the reverse: the tool never reaches a host named there. Both fields sit on a `web_search` or `web_fetch` entry in the `configs` array of the agent toolset. An entry uses one field or the other, never both, and the list it uses can name at most 64 domains.

```python
{"name": "web_search", "allowed_domains": ["docs.example.com", "arxiv.org"]}
```